So that an estimator can see where every machine hour in a quote came from, each manufacturing operation gets its own row with ten columns. They run in this order: Op, Work center / cell, Rung, Path, Cutting data basis, Setup h, Run min/pc, Other rungs, Variance drivers, Toolpath check. These rows sit within the delimiters of the internal cost sheet produced by quote-build, a skill in the Claude for Manufacturing plugin from anthropics/claude-plugins-official.